**Troubleshooting Claude Tag: a member's direct-message data is still stored after they disconnected**

*Symptom.* A member selected **Disconnect** in Slack, or deleted their Claude account on a Team or Enterprise plan, and an admin expected their direct-message history with Claude Tag (Claude in Slack) to go with it.

*Cause.* Neither action deletes the transcript or the notes Claude kept for that conversation, and neither does an Owner turning off direct messages. That data is removed when the workspace the member wrote from is disconnected, when the app is uninstalled from that workspace, or when the Claude organization is deleted.

*A misleading check.* Finding nothing in an organization data export proves nothing, because exports never include Claude Tag session transcripts or memory. On the Enterprise plan with the Compliance API enabled, you can list Claude Tag sessions and read their transcripts through the API instead.

*Fix.* To delete the data of the whole workspace, not just one member's:

1. Go to `claude.ai/admin-settings/claude-tag`.
2. Under **Claude's access**, open the **Channels** tab and select the **Slack** row.
3. Under **Connected workspaces**, disconnect the workspace or the Enterprise Grid.

Uninstalling the app from the workspace in Slack is the alternative, but on Enterprise Grid an uninstall doesn't always delete the data. Pairing the same workspace to the same organization again within a few minutes can cancel a disconnect's deletion.

*What remains.* Routines (scheduled or run-once tasks) that the member set up in a one-to-one direct message survive the disconnect, because they belong to the member's Claude account. The member can ask Claude in that direct message to delete one, and they are turned off if the member is removed from the Claude organization.